A startup's general counsel has an engineer with a promising invention and hopes the firm's AI tooling can write the part of the application that defines what is protected, saving the cost of outside help.

The IP Counsel Plugin in Anthropic's claude-for-legal repository will not do that, and the omission is deliberate: patent claim drafting is intentionally out of scope. Its README describes patent prosecution with claim strategy as a specialist craft that needs a patent agent or patent attorney and should not be outsourced to a generalist tool. The plugin works well alongside a patent prosecution specialist but does not replace one.

The counsel should therefore engage a specialist for the claims. The plugin can still help with surrounding work such as freedom-to-operate triage, IP clause review in agreements, portfolio renewal tracking and infringement triage.